**Can I drop my check on `cache_read_input_tokens` now that cache diagnostics is wired in? Seems redundant.**

Keep both, because they answer different questions. Cache diagnostics on the Claude API compares the structure of two requests: it looks at whether the model, system prompt, tools, or message history diverged from the request whose response `id` you passed. That comparison is independent of whether the prompt cache actually hit.

`usage.cache_read_input_tokens` is the field that reflects cache reads, and it drops to zero on a miss. The `diagnostics` result is meant to be read alongside it. The usage figure tells you whether cached tokens were read, and `diagnostics` tells you whether your request changed and where the change first appeared.